The gotchas file of canva-creator, a skill in Anthropic's small-business plugin, notes that Canva designs listed one by one as separate image blocks render as broken gray "Show Image" placeholders. Presenting all of them in a single grouped response triggers Cowork's side-by-side carousel, which renders correctly. The skill has Claude group the designs and add one prompt below the carousel, such as:

```
Here are 4 hero designs for Week 1. Scroll through the carousel
above and let me know which one to keep.
```